**Q: We're an Azure shop. Is Anthropic's CMEK only for AWS, and should I budget anything for the key itself?**

Azure works. With customer-managed encryption keys (CMEK), your key lives in one of three key management services: AWS KMS, Google Cloud KMS, or Azure Key Vault. For you, that means creating the key in Azure Key Vault, where it stays. The key never leaves that service, and Anthropic keeps no copy of it. Anthropic asks the service to wrap or unwrap the data keys that encrypt your stored data.

As for budget, your cloud provider might charge for the key, so check the provider's pricing for whichever of the three services you pick.